The In-house path of the litigation-legal `/cold-start-interview` skill (anthropics/claude-for-legal) asks for seed documents, which are examples of the counsel's own work that downstream skills match patterns against. Examples include prior board memos, reserve memos, litigation hold templates, exemplar demand letters and a sample risk memo. The target is ten to twenty in total across the interview. Below ten, the footer of the practice profile is flagged LIMITED DATA; skills still run, but their outputs are thinner because they are matching on weaker patterns.